An architect at a game studio has a checking routine for agent traffic that runs three ways: inside one application, in a helper process beside another, and on a shared machine for everyone else. Each arrangement has its own home-made calling convention, and callers must be told by hand which checks exist.

Interceptors, as planned by the Model Context Protocol (MCP) Interceptors Working Group, target this situation. An interceptor is either a validator, which returns a pass/fail decision, or a mutator, which transforms a context payload. The charter of 2026-04-21 plans for both to be discoverable and invocable through MCP's existing JSON-RPC patterns. That is meant to hold across deployment models including in-process, sidecar, and remote service, which match the studio's three arrangements. On that date this was a plan, with SEP-1763 in Draft, so the architect's existing code stays necessary meanwhile.